A data engineer named Mei sees one token listed twice inside a single QuickSwap position in TRES Finance. She needs to know which figure gets compared with DeBank.

The sum is used. The tres-asset-balance-validation skill in the TRES Finance plugin for Claude Code takes each position returned by the `getStatelessWalletsPositions` query and aggregates its `children` (the underlying token entries) by symbol. A position may list a token more than once, such as supply plus unclaimed rewards in QuickSwap or Uniswap V4. String amounts are converted with `float()`:

```python
def aggregate_children(children):
    agg = {}
    for c in children:
        sym = c['symbol']
        amt = float(c['amount']) if isinstance(c['amount'], str) else c['amount']
        if sym not in agg:
            agg[sym] = {'amount': 0, 'assetIdentifier': c.get('assetIdentifier', '')}
        agg[sym]['amount'] += amt
    return agg
```

The skill also uses the position's `displayName` to identify the protocol and token composition.